**Q: We already have a C++/CLI wrapper around the Zoom Video SDK for our WinForms client. Am I right that a WPF version can reuse that wrapper?**

Yes. According to the Zoom plugin's UI Integration Guide for Zoom Video SDK Windows (in Anthropic's knowledge-work-plugins repository), a C# WPF app uses the same C++/CLI wrapper as a WinForms app. That wrapper, the `ZoomSDKManager` class, sits between managed C# code and the native C++ SDK.

Reuse doesn't make the port free, though, because the guide says WPF needs additional WPF-specific handling. The wrapper produces `Bitmap` frames, so the C# interop code has to convert them to WPF's `BitmapSource` type, and the window code has to reach the UI thread through the `Dispatcher` in place of the WinForms `InvokeRequired` check.